**Q: What's the urgency? Why does Salesforce's Meir Amiel think AI safeguards can't be handled later?**

His argument is that adoption will happen either way. Amiel, Salesforce's President and Chief Trust and Infrastructure Officer, said in an interview Anthropic published on December 18, 2026 that everyone sees the generational potential of AI and the value it can create, so organizations will find ways to use it. "If we don't give customers a trusted path, they'll find their own," he said, and that is where mistakes can introduce real security, privacy, and compliance risks. He concluded that trust has to be built in at the foundational layer, not added after the fact, so organizations have a secure, governed way to use AI from the start.